Custom connectors tied to a compromised MCP tunnel in Claude Enterprise are removed by an Owner (Owner or Primary Owner). The Owner opens **Organization settings > Connectors** at https://claude.ai/admin-settings/connectors and removes each custom connector that points at the tunnel domain. The step is skipped when the tunnel's connectors are already removed. Connectors are added again later, with new URLs, as part of setting up the new tunnel.